A founder running a six-person software company wants to read how another business made a product in which one AI agent helps people build other AI agents. She is after the reasoning behind the choices more than a feature list.

Anthropic published an article on that subject on October 5, 2026, titled "How Cresta turned CX expertise into an agent builder on the Claude Agent SDK." It belongs to the series "How startups build with Claude," which looks at the decisions behind AI products. The article describes how Cresta brought its expertise in AI-native customer experience (CX) into Conductor, an agent that helps developers build and improve other agents, and how it built Conductor on the Claude Agent SDK. It also covers how the Cresta team evaluates Conductor with every new Claude model.